The IT administrator at a diagnostics company has been asked to give scientists a way to turn raw instrument files into a standard format through Claude. He has downloaded the ZIP file they pointed him to and wants to know what must be in place before he uploads it.

The file is the `instrument-data-to-allotrope` skill, which converts instrument outputs into Allotrope Simple Model (ASM) JSON or flattened 2D CSVs. As an Organization Owner on a Claude Team or Enterprise plan, he checks two settings first. In Claude.ai he opens Organization settings, searches for "Skills" and clicks the first result. There he makes sure that the switch for skills and the switch for code execution are both turned on. After that, he opens the organization's skills and plugins, selects the add button at the top, and uploads the ZIP.